Once a chart has been explored, the findings often need to become prose for a committee, with the uncertain claims marked. In the Claude app at claude.ai (web or desktop), a user who has charted a CSV can get that text in the same conversation, adding an instruction such as "Flag where I should hedge" so the draft shows where caution is needed. The user then revises it. This step is asking Claude to write up the report paragraph from what the chart showed.